A florist wants Claude to handle her weekly wholesale order check the same way every time, and her nephew offers to set it up. He isn't sure which files to create or where they go.

Anthropic's Small Business plugin, in the GitHub repository anthropics/knowledge-work-plugins, answers this in `small-business/skills/build-agent/reference/skill_authoring.md`. That file defines the structure a skill built by the build-agent skill must follow so that it works like everything else in the plugin:

```
skills/<name>/
  SKILL.md              required — frontmatter plus numbered steps
  reference/            optional — detail that loads on demand
    <topic>.md
```

`SKILL.md` is the only required file. The nephew, out of habit, wants to add a `tests/` directory. He should leave it out: the plugin doesn't use them, and a link to one that doesn't exist is a broken reference.